SEP-2596, the Model Context Protocol (MCP) feature lifecycle policy created 2026-04-17, identifies no security implications. It is a governance change that adds no protocol surface, transport, authentication flow or trust boundary. It does claim an indirect security benefit: a defined deprecation path gives the project a predictable mechanism for retiring features later found to be unsafe, which is the purpose of its Expedited removal clause.